**Backing up Claude memory or moving it to another AI service**

Someone who wants a backup of what Claude remembers, or who plans to move to a different AI service, needs the memory in a file of their own. On the legacy Claude memory experience, the person has Claude write out its memories verbatim in a chat, copies that exported memory, and pastes it into a local file on their computer. These steps are for legacy users, who see Memory in Settings > Capabilities or the Generate memory from chat history setting.